**When Claude asks to restart the bash session, can I just clear my output buffer and keep the same shell? I'd like the dev server I started to stay up.**

No, a restart replaces the shell. When Claude calls the bash tool (`bash_20250124`) on the Claude API with `{"restart": true}` as its input, your application should do three things: kill the shell process, start a new one, and return a `tool_result` block that confirms the restart.

The restarted session starts clean. The working directory, the environment variables and any running processes from the old session are gone, and that includes a dev server launched inside it. If later commands need that server or a particular variable, it has to be set up again in the new session.